A learning engineer adapting Anthropic's k12-teacher-skills repository thinks she can save time by having Claude load every reference file before it writes any math questions. The `k12-check-for-understanding` skill rules this out for one file. Step 6 (Verify) starts only once both files, the student check and the teacher guide, exist, and Claude is told not to open `references/verification.md` during Step 4 (building the check) or Step 5 (output).

The skill gives its reason: that file "is a gate on the written artifact, not build guidance," and reading it early turns it back into a checklist ticked against what Claude meant to write. The order is therefore fixed: build the items, write the output, and only then open the verification file and test the text as it actually stands.